**The Managed Agents endpoints beneath `ant apply`**

The Claude Managed Agents (beta) endpoints are the underlying API that both the CLI and the SDKs drive. For defining agents and environments, most users should work a level above them: write the definitions as files, keep those files under version control, and sync them with this CLI command:

```
ant apply
```